**Q: gcloud command to turn on what Claude Models on Google Cloud (Anthropic managed) needs? Does it have to run on every deploy?**

A single command enables both required services:

```bash
gcloud services enable claude.googleapis.com \
  anthropic-managed-claude.cloudpartnerservices.goog \
  --project=my-project-id
```

Swap `my-project-id` for the ID of your own Google Cloud project. If you prefer the browser, you can enable both services from the Claude page in the Google Cloud console or from **APIs & Services**.

There's no need to run it on each deploy. Enabling is done once per project, so you repeat it only when you bring another project onto Claude Models on Google Cloud (Anthropic managed).